A manual thinking budget (`budget_tokens`) and custom sampling values both have to come out of a Claude API request aimed at Claude Sonnet 5. Under API version `2026-10-21`, even default sampling values are refused, so leave those parameters out. What the model does offer is `effort`, with five levels: `low`, `medium`, `high`, `xhigh`, `max`. Adaptive thinking needs no `thinking` field on this earlier Sonnet, whose coding and agentic quality is close to Opus.